A technology radio program's producer built a small briefing tool for the host, and this week's segment is on Claude Mythos. The tool matches only titles that begin with "Claude Mythos", so it returned one Anthropic document and missed three.

Claude Mythos models are documented in four system cards, Anthropic's detailed documentation for Claude models. Only Claude Mythos Preview has a card to itself, at https://www.anthropic.com/claude-mythos-preview-system-card. The other three Mythos models each share a card with the Claude Fable model of the same version number, and Fable comes first in the title:

- Claude Fable 5 and Mythos 5 System Card, covering Claude Mythos 5
- Claude Fable 5.1 and Mythos 5.1 System Card, covering Claude Mythos 5.1
- Claude Fable 5.2 and Mythos 5.2 System Card, covering Claude Mythos 5.2

Matching "Mythos" anywhere in a title on the Claude Platform "Model cards" page finds all four.